**Q: What happens in tres-rollup-review when a rule matches nothing at all?**

A `subTransactionCount` of 0 from the preview query stops the rule. The tres-rollup-review skill in the TRES Finance plugin for Claude Code has two modes. In Mode A, the pre-create gate invoked by the tres-rollup-rules skill, the candidate gets a DROP verdict and must not be created. In Mode B, the standalone review of submitted or pending rules, it gets a blocking flag. The wording is "matches 0 sub-txs as configured". The skill also tells Claude to name the filters that zero out the count, since the reason is the useful part. Common culprits are `minAmount > maxAmount`, an identifier on the wrong direction, or an inverted date range.